A clean `helm install` doesn't prove that DNS works for Claude Managed Agents (beta) sandboxes on GKE. On a new Standard cluster left at its defaults, the `cma-sandboxes` chart installs successfully even when one value is missing, and the sandboxes then fail to resolve hostnames. Autopilot clusters need the same value, while a kube-dns cluster that runs no NodeLocal DNSCache is the lone setup that doesn't. The value in question is the top-level `gke` setting in `cma-values.yaml`.